A technical writer documenting her company's support bot needs to explain what happens after a request goes out with an external tool server attached. Which steps are left for the developers, and which happen on their own?

Anthropic described the sequence when it announced the MCP connector for the Anthropic API in beta on May 22, 2025, alongside Claude Opus 4 and Sonnet 4. When a request has Model Context Protocol (MCP) servers configured, Claude automatically:

1. Connects to the specified MCP servers.
2. Retrieves the available tools.
3. Reasons about which tool to call and what arguments to pass.
4. Executes tool calls agentically until a sufficient result is achieved.
5. Manages authentication and error handling.
6. Returns the response with the integrated data.

The developer's part is adding the remote MCP server URL to the request.